**Reading rate limits programmatically, org-wide and per workspace**

*I maintain our capacity dashboard. Can the Python SDK report our Claude rate limits for a given model, and separately for one workspace?*

Yes, the Admin API has a rate limit report at each level:

```python
client.beta.organization.rate_limits.list(model="claude-opus-5-6")
client.beta.organization.workspaces.rate_limits.list("wrkspc_...")
```

The first call is the organization's report. Its filters, `model` and `group_type`, are optional; the example narrows the results to `claude-opus-5-6`. The second call takes a workspace ID and reports on that workspace alone.

Both lists are paginated, so have your dashboard treat them like other Admin API list endpoints instead of assuming that one response holds everything. In Python, iterating over the result fetches further pages automatically.